Halfway through drafting a grant proposal, a nonprofit's writing assistant sometimes stops typing on screen, and the app's autosave then stores half a paragraph. The app runs on Claude Managed Agents (beta, header `managed-agents-2026-04-01`) and builds its draft from event deltas, the `event_delta` fragments that preview text while the model generates it.

Those previews are best effort. When the server is under load, it might shed deltas for an event: the client gets a contiguous prefix of the text and nothing more for that event. The buffered `agent.message` still arrives complete, so autosave should store it and never the accumulated preview. With the Python SDK:

```python
with client.beta.sessions.events.stream(
    session.id, event_deltas=["agent.message"]
) as stream:
    for event in stream:
        match event.type:
            case "event_delta":
                print(event.delta.content.text, end="")  # display only
            case "agent.message":
                final_text = "".join(
                    block.text for block in event.content if block.type == "text"
                )
            case "session.status_idle":
                break
```